**Q: To catch refusals I search the error text for certain phrases. It feels fragile. Does the Claude Agent SDK for TypeScript mark refusals in some proper field?**

Yes, and you can drop the phrase matching. Version 0.3.162 of the Claude Agent SDK for TypeScript made refusal error messages carry `stop_reason: "refusal"` and `stop_details`. Both appear on the assistant message and in session transcripts.

The change was made so that SDK consumers can detect refusals without text-matching the error content. Check whether `stop_reason` equals `"refusal"`, and read `stop_details` alongside it. Because session transcripts carry the same fields, code that reviews transcripts afterward can use the same check as code that handles assistant messages. This requires 0.3.162 or later.